**I'm writing an MCP server that serves skills. Can I shorten the description in the listing, or give the skill a nicer name than its folder?**

Neither is allowed by the Model Context Protocol (MCP) Skills Extension proposal (SEP-2640, Final status, created 2026-04-23). The `frontmatter` object in a `skills/list` entry MUST be identical in content to the YAML frontmatter of the `SKILL.md` it describes, so a trimmed description breaks the rule. The last `<skill-path>` segment of the entry's `uri`, the one just before `SKILL.md`, MUST also equal `frontmatter.name`:

```json
"uri": "skill://acme/billing/refunds/SKILL.md",
"frontmatter": {
  "name": "refunds",
  "description": "Process customer refund requests per company policy",
  "license": "Apache-2.0"
}
```

Here the path ends in `refunds`, which matches the name. To change the description, edit the `SKILL.md` itself. To rename the skill, change the path segment along with the name.